**Which key starts voice dictation in Claude Code, and is it a different setting for hold and tap?**

There is only one setting. In the Claude Code CLI, the dictation key is whatever is bound to the `voice:pushToTalk` action in the `Chat` context, and out of the box that is `Space`. Hold mode (keep the key down while you speak) and tap mode (tap once to start, again to send) both read that single binding, so changing it affects both modes at once. To pick a different key, edit `~/.claude/keybindings.json` and assign your key to `voice:pushToTalk` under the `Chat` context.